**Questions a change proposer must be able to answer**

Proposing an edit to a Claude-powered app during eval hill-climbing means knowing several things. How did each train case score on every metric? The train rows of `results.jsonl` say. How has it trended over earlier rounds? That is in the train rows of `trajectory/scores.tsv`. What is being edited, and what may not be touched? The current artifact and the scope and off-limits list cover those. Which metric matters now? In the first round, the stated goal and its guardrail metrics. These inputs, with last round's train traces, go to the analyzer subagent.